A computer science student named Tomasz is writing his first Claude Code plugin and wants a shell script that saves both a few settings and a block of instructions into one file. The ralph-loop plugin's `scripts/setup-ralph-loop.sh`, shown in the plugin-settings reference of the plugin-dev toolkit, does this with a heredoc, which feeds the lines between `<<EOF` and `EOF` into `cat`:

```bash
cat > ".claude/ralph-loop.local.md" <<EOF
---
iteration: 1
max_iterations: $MAX_ITERATIONS
completion_promise: "$COMPLETION_PROMISE"
started_at: "$(date -Iseconds)"
---

$PROMPT
EOF
```

Between the two `---` lines sits YAML frontmatter, the structured settings block. It starts the counter at `iteration: 1`, records `max_iterations`, wraps `completion_promise` in quotes, and stamps `started_at` with the output of `date -Iseconds`. Everything after the closing marker is the markdown body, which here holds the prompt itself.